The cold-start interview of Anthropic's product-legal plugin (anthropics/claude-for-legal) records its Part 0 answers, on the user's role and connected integrations, in the plugin config. It writes `## Who's using this` and `## Available integrations` immediately after `## Who we are`, and it updates `## Outputs` so that the work-product header is conditional on role. A user who sets up a connector later re-runs this command:

```
/product-legal:cold-start-interview --check-integrations
```